**Where margin and rates may appear**

A customer reading a quote from Anthropic's Claude for Manufacturing plugin is not meant to see a margin line; that line is confined to the estimator's internal cost-basis sheet. Rates are similarly restricted: `shared/secret-config.md` governs how they are resolved, and they are displayed only where the audience rule permits. The ERP receives no write-back, since filing and sending the quote document are the estimator's tasks. All three limits are set in the approval gates of the `quote-build` skill.